On a hobby forum, Noelle, a freelance bookkeeper, finds a downloadable folder from a stranger that promises to make Claude better at invoices. She is tempted to add it but wonders whether there is any risk.

The folder is an Agent Skill, and Anthropic gives a warning that applies directly. Skills contain instructions, scripts, and resources, and they can include executable code. Anthropic notes that the feature gives Claude access to execute code, which is powerful but calls for care about which skills are used. Its advice is to "stick to trusted sources to keep your data safe."

For Noelle, the deciding question is whether she trusts where the folder came from. She has alternatives: Anthropic provides skills for common tasks like document creation, examples she can customize, and the ability to create her own.